Four accountants on one close team each write commentary their own way, and their lead has just spent a session correcting Claude Cowork until the draft met her standards. She can keep that work. A plugin skill in Cowork, such as `/variance-analysis` from the Finance plugin, is a starting point that she can customize with her own practices, and a finished task can be saved as a new skill. One prompt covers either route:

```
Make what we've done in this task so far into a skill, or edit the /variance-analysis skill with my feedback.
```

After a few minutes of conversation the skill runs with her standards from then on. Sharing it with teammates puts everyone on the close on the same version, threshold, format and voice.